How much revenue Klaviyo shows, which Google Merchant Center products have issues, and how Amazon sales break down by ASIN, Amazon's product identifier, are questions a seller can ask Claude once the right plugin is added. The same goes for general questions on stock, top products, average order value, orders and sales. All of these topics appear in the Claude marketplace listing for the Windsor.ai for E-commerce plugin.